Three slash commands, each beginning with a forward slash and the word "video", come with one video-analysis plugin in the Claude marketplace:

```
/video
/video-dir
/video-last
```

The plugin that provides `/video`, `/video-dir` and `/video-last` is LetMeWatch, whose listing says it lets Claude analyze screen recordings, bug reports, tutorials and any video content by extracting key frames with scene detection.